**Research is on and my Google integrations are on, yet Claude isn't pulling from our internal docs. Fix?**

Tell Claude where to look. Prompt it with "Pull relevant context from [relevant internal knowledge source]," replacing the bracketed part with the place that holds your material. For example:

```
Pull relevant context from my Google Docs.
```

Research, Claude's multi-search feature, runs across the web and your internal context, such as Gmail, Google Calendar, and Google Docs when connected, and this prompt steers it toward the internal material. The feature is available on Pro, Max, Team, and Enterprise plans on the web, Claude Desktop, and Claude Mobile, and it requires web search to be turned on.